# How to move a seat-based Claude Enterprise plan to usage-based billing

These steps are for admins of a Claude Enterprise organization who want to switch from the older seat-based plan to the current usage-based model, in which the seat fee covers access only and usage is billed separately at API rates.

**1. Confirm which plan you have.** Open Organization settings > Members at claude.ai/admin-settings/members and read the seat types listed there. If your Enterprise members hold seats labeled "Standard" and "Premium", you are on the seat-based plan and the rest of these steps apply. Seats labeled "Chat" and "Chat + Claude Code" indicate a different arrangement, an existing usage-based plan with two seat types, which these steps do not cover.

**2. Know what holds in the meantime.** Nothing about a seat-based Enterprise plan has changed. Your seat types, your usage limits and your usage credit options all remain as they are until you migrate. This stability has a deadline, because the seat-based billing model cannot be kept past your next contract renewal.

**3. Ask for the migration.** Get in touch with your Anthropic Contact, or reach Anthropic's Sales team at claude.com/contact-sales. Either one is the route for a Standard and Premium organization that wants to move to usage-based billing.

**4. Plan your cost controls.** Once on the usage-based plan, admins can set spend limits for the whole organization and for individual users.